# Choosing a PDF tool: a decision guide from the research-agent demo's `pdf` skill

The research-agent demo in the anthropics/claude-agent-sdk-demos repository includes a skill named `pdf`, a guide that Claude uses when it processes, generates or analyzes PDF documents. Its quick reference table names a best tool for each common job, and those picks sort by what you want to do with the file.

**You want to combine or divide documents in Python.** The table picks pypdf for both jobs. Merging comes down to calling `writer.add_page(page)` for each page of each input. Splitting follows the pattern of one page per file.

**You want to merge from a shell instead.** The pick changes to qpdf, which the table abbreviates as `qpdf --empty --pages ...`. The skill's full example reads:

```bash
qpdf --empty --pages file1.pdf file2.pdf -- merged.pdf
```

**You want the words or the tables out of a document.** Both jobs go to pdfplumber. Call `page.extract_text()` for text and `page.extract_tables()` for tables.

**The document is a scan.** Here the table names pytesseract for OCR (optical character recognition, which reads text from pictures of pages). It attaches one condition: convert the PDF to images first.

**No PDF exists yet and you need to make one.** Use reportlab, which the table offers in two styles, Canvas or Platypus.

**The PDF is a form to be filled out.** The table lists two tools, pdf-lib or pypdf, and gives no code for this row. Instead the skill tells Claude to follow the instructions in forms.md, a separate file of the skill.